`client.beta.sessions.delete` and `client.beta.sessions.archive` are two distinct methods in the TypeScript SDK for Claude Managed Agents (beta). The first deletes a session and the second archives one. They take the same kind of argument, a session ID such as `"sesn_011CZxAbc123Def456"`, so the method name is what decides which operation is performed.

```typescript
// Delete a session
await client.beta.sessions.delete("sesn_011CZxAbc123Def456");

// Archive a session
await client.beta.sessions.archive("sesn_011CZxAbc123Def456");
```